Stored credentials of a compromised Claude Enterprise MCP tunnel are deleted so that a new install doesn't use the old certificate authority (CA) again. Work with the install's own cluster context, name and directory, and include your own CA if you deployed one. Backups are deleted too, when no install uses the CA. One thing is kept: if your security team needs evidence, first put a single copy in encrypted offline storage.